**Full indexing versus gathering context on the fly**

Effectiveness and flexibility are the two grounds on which Anthropic prefers on-demand searching and file reading to indexing an entire codebase. A tool that is skilled at sifting through code can collect the context for a task while it works. Anthropic finds that Claude Code has this skill, and Claude Code accordingly relies on a search tool and on-command file reads instead of a full index.